`CLAUDE_CODE_LOOP_KEEPALIVE` is a Claude Code environment variable that, set to `1`, keeps the older behavior of self-paced `/loop`. Before version 2.1.319, a self-paced loop whose turn finished without rescheduling got a fallback wakeup scheduled for it. From 2.1.319 on, the loop ends in that case unless the variable is set.

```
CLAUDE_CODE_LOOP_KEEPALIVE=1
```